**A pairing session: getting a PDF ready for upload in Rust**

Mara and Teo were adding Files API support to a program written with the Anthropic Rust SDK. Teo had the keyboard and began with the `use` lines.

"`Upload` sits directly under `anthropic`," Mara said, "and the two block types for the message live under `types::messages`." Teo typed:

```rust
use anthropic::Upload;
use anthropic::types::messages::{ContentBlockParam, DocumentBlockParam};
```

He asked what `Upload` was for. Mara explained that it is the value that represents the file to be sent, and that the SDK offers two constructors. A file that already sits on disk is loaded with `Upload::from_path("report.pdf")`. Data that the program holds in memory goes through `Upload::from_bytes(bytes, "report.pdf")`, which takes the bytes and a file name.

Their report was on disk, so Teo chose the first and wondered where the media type belonged. Mara told him to chain `.content_type(...)` onto the `Upload`, with `application/pdf` for a PDF:

```rust
let upload = Upload::from_path("report.pdf").await?.content_type("application/pdf");
```

"If we switch to bytes later, does that call change?" Teo asked. It does not, Mara said, since an upload built by `from_bytes` takes the same `content_type()` call.

The last step of the session sent the file:

```rust
let file = client.files().upload(upload).await?;
```

Teo noted that the call hands back a file object. Mara pointed to its `id` field: the message that they planned to write next would pass `file.id` to a content block so that Claude is directed to the uploaded report.